**Exercises with answers: how much Claude API credit arrives, and when**

These problems concern the monthly Claude API credits bundled with certain Claude subscriptions. All amounts are in USD.

**1. A research lab on the discounted Scientists Team plan has six Standard seats and one Premium seat. What is its monthly credit?**
$220. Discounted Team plans (Nonprofit and Scientists) use the ordinary Team rates of $20 per Standard seat and $100 per Premium seat, so the sum is $120 plus $100. The amount lands in one pooled balance.

**2. A Team plan has ten Standard seats and four Premium seats. What does it receive?**
$500. The seats add up to $600, but the pooled Team balance is capped at $500 a month.

**3. A team with three Standard and two Premium seats adds a Premium seat mid-month. What changes?**
The current credit stays at $260, and the next month's credit is $360. Every Team credit, including the first, is computed from the seats on the plan at the start of that billing month.

**4. Rank Max, Ultra, Pro, and Enterprise by monthly credit.**
Ultra receives $200 and Max receives $100. Pro and Enterprise receive nothing, and neither does Free.

**5. A Max subscriber spends $35 of the credit in one billing cycle. How much carries forward?**
None. The remaining $65 expires when the cycle ends, and a new credit arrives shortly after the next plan payment is processed.

**6. Does an annual plan deliver a year of credits at once?**
No. Annual plans receive credits monthly, and unused credits expire monthly without rollover.